**I've been clicking around the Admin Console looking for somewhere to paste our Claude API key for Claude Desktop on 3P, and I can't find it. Am I missing something?**

You aren't, because that setting is not available in the Admin Console. The key is `inferenceAnthropicApiKey`, a string labeled "Claude API key" in the app, supported since version 1.8089.0. It holds the key for the Claude API, and you can set it in an MDM profile or the local configuration file, or return it from a bootstrap server.

If you would rather have people sign in with their browser, or use a helper script, change the Credential kind setting, `inferenceCredentialKind`.